On the Claude Code command `claude plugin update`, the `-s, --scope <scope>` flag selects which installation to update and accepts four values: `user`, `project`, `local`, or `managed`.

```bash
claude plugin update formatter@my-marketplace --scope project
```

Without the flag, the scope is auto-detected: the command checks local, project, user, then managed, and updates the most specific scope the plugin is installed at for the current project. Before v2.1.281 an omitted `--scope` meant `user`, so pass the flag on those versions for other scopes.